An operations engineer is reviewing logs for a product-review summarizer built on the Claude API. Each request has a fixed preamble of examples followed by one new review. All calls succeed, but the bill looks high, and she wants to know what the numbers mean.

The response `usage` object shows the pattern. `cache_creation_input_tokens`, the tokens written to cache, appears on every request. `cache_read_input_tokens`, the tokens served from cache, never covers the full shared preamble.

That pairing is the signature of automatic prompt caching wasted on a unique tail. The top-level `cache_control` field places its breakpoint after the last cacheable block, which is the review that never recurs, so each write goes unread. She replaces the top-level field with an explicit `"cache_control": {"type": "ephemeral"}` marker on the last block of the preamble, then checks that reads cover it.